The finance plugin in Anthropic's knowledge-work-plugins GitHub repository defines six connector categories in its CONNECTORS.md. Each has a placeholder, a name beginning with two tildes that plugin files use for whatever tool the user connects in that category. Data warehouse is `~~data warehouse`, email is `~~email`, office suite is `~~office suite`, chat is `~~chat`, ERP / accounting is `~~erp`, and analytics / BI is `~~analytics`. The last two placeholders are shorter than their category labels.